# Questions and answers: self-hosted Claude Managed Agents on Kubernetes and Docker Compose

**How does an organization get self-hosted Claude Managed Agents?**
Contact your Anthropic account team to request access. A deployment then runs on one of two platforms, Kubernetes or Docker Compose.

**An upgrade item tells me to change a server setting. Which file do I edit?**
That depends on the platform. On Kubernetes, put it under `server.config` in the server values file, `cma-server-values.yaml`. On Docker Compose, put it in `compose.config.yaml`.

**Does everything in the Kubernetes values file go under `server.config`?**
No. Upgrade items marked Kubernetes name chart values, and chart values are placed outside `server.config`.

**We use a separate database role for migrations. Is the standard upgrade to 0.20.0 enough?**
It isn't, on either platform. That setup calls for the additional steps for customized deployments.

**What else counts as a customized deployment?**
On Kubernetes, the extra steps also apply if you use the egress gateway, a sandbox image of your own, or the Files API. On Docker Compose, they also apply if you use agent identity.

**What is the new archive's `CHANGELOG.md` for?**
It has an entry for each release and covers the less common changes. Read the entries for all releases after the one you run. Pay particular attention to security fixes, because some may call for replacing keys.

**The changelog describes an upgrade procedure too. Should I follow it?**
No. Use the procedure in the documentation's upgrade guide for self-hosted Claude Managed Agents, and treat the changelog as a list of changes to review.